**How do I hand my custom tool's output back to a Claude Managed Agents session in TypeScript?**

*I'm new to this. My agent asked for my `run_tests` tool, I ran the tests locally, and now I'm holding the output. Where does it go?*

Send it into the session as a `user.custom_tool_result` event. That event has a `custom_tool_use_id`, naming the call you are answering, and a `content` array of blocks holding the output. With the TypeScript SDK (`@anthropic-ai/sdk`), where Managed Agents lives under `client.beta`, it looks like this:

```typescript
await client.beta.sessions.events.send(session.id, {
  events: [
    {
      type: "user.custom_tool_result",
      custom_tool_use_id: "sevt_abc123",
      content: [{ type: "text", text: "All 42 tests passed." }],
    },
  ],
});
```

Even a one-line result is wrapped in a text block inside the array.